**No error, but the stream was not filtered**

A mistyped GJSON path can go unnoticed when the `ant` CLI processes a Claude API stream or list. The command does not fail, and the sign of trouble is in the output: any item that the path didn't match is shown in full instead of in reduced form. Code that reads this output cannot rely on a failure to detect the mismatch. This is the defined behavior of `--transform` when it runs item by item and finds nothing.